Nadia's documentation search handles "how do I compare two runs with the same input" well, yet typing an exact name such as `DiffExecutor` sometimes brings back loosely related text. She has been falling back on her editor's find command.

Contextual BM25 hybrid search, described in the Claude Cookbook contextual retrieval guide (published September 13, 2024), targets this gap. It combines two methods with opposite strengths. Semantic search, which compares embeddings, captures conceptual similarity and paraphrases but can miss exact keyword matches. BM25, a probabilistic keyword ranking algorithm, catches exact terminology, function names and specific phrases, though it lacks semantic understanding.

The hybrid approach runs both searches and merges their result lists with Reciprocal Rank Fusion. It reduces retrieval failures beyond what contextual embeddings achieve alone, so Nadia would add the keyword side to her existing semantic search instead of replacing it.